**Message streaming, Resumable Messages and message threads**

Message streaming returns a Claude Messages API response incrementally, as server-sent events, during generation. Resumable Messages picks up a long response from its stopping point by means of a resumption token. Message threads send only the new messages on each request, giving long-running agents a faster time to first token, especially in long conversations. A related Claude Platform behavior, streaming refusals, applies when streaming classifiers stop a response for a possible policy violation. The stream then ends with this value:

```json
"stop_reason": "refusal"
```